**Three Desktop-Control Projects in Claude Quickstarts, Compared**

The anthropics/claude-quickstarts repository holds three projects in which Claude operates a desktop computer. They differ in purpose and in how they reach the desktop.

| Project | What it is | Environment |
|---|---|---|
| Computer Use Demo | An environment and tools that Claude can use to control a desktop | Containerized |
| Computer Use Best Practices | A pedagogical reference implementation of a computer-use agent | Native macOS desktop |
| Computer Toolset Quickstart | A minimal example of the computer toolset, in Python and TypeScript | One desktop over VNC |

The Computer Use Demo supports `computer_toolset_20260801`, which the README describes as the latest toolset shape. In that shape, every computer action is a member tool, and the model calls it by name.

The Computer Toolset Quickstart covers the same `computer_toolset_20260801` toolset in a smaller form. Its driver speaks RFB, the VNC protocol, without a VNC library. One script runs the driver with the tool runner, and another exercises the driver without a model. The project shows the interface and is not production code.

Computer Use Best Practices differs from the containerized demo because it runs directly against the macOS desktop, and the README warns: "run it in a VM!" Its subject is the set of patterns that make computer-use agents more reliable and cost-effective. These are explicit tool definitions, correct image sizing and pruning, prompt caching, server-side compaction, batched tool calls, a sandboxed shell, and trajectory recording. Anthropic's computer-use best-practices guide, at claude.com/blog/best-practices-for-computer-and-browser-use-with-claude, is its companion.